The three `cmek_key` errors of the Claude Messages API diagnose a workspace that uses a customer-managed encryption key (CMEK). Both `cmek_key_disabled` and `cmek_key_network_blocked` mean that your key management service (KMS) refuses Anthropic. The third, `cmek_key_unreachable`, means something different: Anthropic can't reach your KMS. Any of them can persist for a few minutes after you fix the problem.